# House style guide for authors of Claude client tools

A client tool is one that the application defines in the `tools` parameter of a Claude Messages API request and runs in its own code. These rules apply to tools offered to Claude Opus 5.6.

**Rule 1: Write descriptions in detail.** When Claude produces an invalid call, the usual reason is that it didn't have enough information to use the tool. During development, respond to such calls by expanding the `description` values in the definition.

**Rule 2: Turn on strict tool use for schema conformance.** Adding `"strict": true` to the definition makes each completed call match `input_schema`:

```json
{
  "name": "get_weather",
  "description": "Get the current weather in a given location",
  "strict": true,
  "input_schema": {
    "type": "object",
    "properties": { "location": { "type": "string" } },
    "required": ["location"],
    "additionalProperties": false
  }
}
```

**Rule 3: Report rejected calls.** If application code finds a call invalid, such as one that omits a required parameter, it returns a `tool_result` block that states the error and includes `"is_error": true`. That gives Claude Opus 5.6 the chance to repeat the call with corrections.

**Rule 4: Report runtime failures.** A valid call can still fail when the tool executes. Put the error message in the `content` of a `tool_result`, flag it, and send it inside a `user` message:

```json
{
  "role": "user",
  "content": [
    {
      "type": "tool_result",
      "tool_use_id": "toolu_01A09q90qw90lq917835lq9",
      "content": "ConnectionError: the weather service API is not available (HTTP 500)",
      "is_error": true
    }
  ]
}
```

Rules 1 and 2 target invalid calls. An HTTP 500 from a weather service is an execution error and falls under Rule 4.